An engineer at a car-rental company is writing the checklist for moving a fleet-management integration off version 1.x of the Anthropic Helm chart for Claude Platform MCP tunnels (research preview). Every item so far edits a file in the repository, and she suspects something outside the cluster also has to change.

One item lives in the Claude Console. With programmatic access, the chart's setup component authenticates to the Tunnels API through Workload Identity Federation, using a federation rule that carries a scope. When upgrading from chart 1.x, she updates that rule's scope from `org:manage_tunnels` to `workspace:manage_tunnels`, the scope that programmatic access calls for with the current chart, 2.1.0.

The Console edit accompanies the `values.yaml` change introduced by chart 2.0.0, which moves the `tnl_...` value from `api.wif.tunnelId` to `tunnel.id`.